A small recruiting firm's only developer has been asked to turn candidate notes into Word files automatically. She writes JavaScript all day but has never produced a .docx from code, and she wants a guide she can trust before touching anything.

Anthropic's claude-agent-sdk-demos repository on GitHub has one. Its Resume Generator demo ships a docx skill containing `resume-generator/.claude/skills/docx/docx-js.md`, titled "DOCX Library Tutorial". The file teaches how to generate .docx files in JavaScript or TypeScript with the `docx` library.

Her instinct is to jump straight to the part she needs. The tutorial warns against that at the top: "Read this entire document before starting." Critical formatting rules and common pitfalls are spread through the whole file, and skipping sections may leave her with corrupted files or documents that render incorrectly. She reads it from start to finish first.